Four independent sub-questions can be handled by four duplicates of the same agent in a Claude Managed Agents (beta) session. The coordinator, the agent in charge of delegation, passes one standalone piece to each duplicate and then combines their findings. Nothing about the duplicates is configured separately, because they match the coordinator in model, system prompt and tools. Delegation stops at that level, since a duplicate has no ability to hand work onward. What enables this behavior is the roster entry `{"type": "self"}` in the agent's `multiagent` block, shown here in Python:

```python
"subagents": {"type": "enabled", "predefined_agents": [{"type": "self"}]}
```